During a test of an invoice-extraction app built on Claude, the grading code crashed on three invoices. The script logged them as scored rows, and every restart since has skipped them.

Where a failure is recorded depends on its kind. In a Claude app eval, `results.jsonl` holds rows keyed by `(case, rep)`, meaning one test input and one repetition of it. Graded outcomes such as refusals belong there, with the failure class (the label for why the attempt failed) stored in `grade` or in the row's `meta`.

Harness failures, such as a grader crash, can go in an errors sidecar, a separate file named `errors.jsonl`. They must not occupy the `(case, rep)` slot in `results.jsonl`, because resume treats a filled slot as done and never re-runs it. Logging the three invoices in the sidecar leaves their slots open.